Sending answers, following live events, replaying history and checking for termination all go through one object in the TypeScript reference loop that serves custom tools for Claude Managed Agents (beta). The respective calls are `sessions.events.send(session.id, { events: [event] }, { signal })`, `sessions.events.stream(session.id)`, `sessions.events.list(session.id)` and `sessions.retrieve(session.id)`. Note that the send wraps its event in an `events` array and passes an `AbortSignal` as a third-argument option. The shared object is configured for 10 retries and is created once:

```typescript
const sessions = client.withOptions({ maxRetries: 10 }).beta.sessions;
```